**Who manages it: the question that picks the Google Cloud client in PHP**

Before writing PHP for Claude Models on Google Cloud, find out whether the offering you have is run as Google managed or as Anthropic managed. The answer settles the class. If Anthropic manages it, the Anthropic PHP SDK supplies a beta client named `Anthropic\GoogleCloud\Client`. If Google manages it, the matching class is `Anthropic\Vertex\Client`.